**Q: If every control passes in the Claude Enterprise security center, we can say our Claude deployment is certified secure, correct?**

No. The security center is guidance, not a guarantee. Its checks compare your organization's settings with Anthropic's recommended configuration, so a Passed status means that a control matches the recommendation. Neither the page nor its downloadable PDF report is a security certification.

Keep in mind that the results come from two places. Claude checks some controls automatically, while others are confirmed manually by a person because the security center can't read them, such as settings in a device management tool. Automatically checked results are labeled separately from manually confirmed controls.